**Testing a newly installed code intelligence plugin**

To find out whether a code intelligence plugin is working in a Claude Code terminal session, give its language server something to report. Have Claude add a type error to a file in that language and repair it afterward. Then read the conversation just below the edit that created the error. The sign of a server that started is this diagnostics line:

```
Found N new diagnostic issues in M files (ctrl+o to expand)
```